A data engineer's agent, written with the Claude TypeScript Agent SDK, waits on long imports by arranging to resume later. Her progress page estimates the resume time by adding the requested delay to the current clock, and the estimate is sometimes wrong.

The agent arranges the pause with the `ScheduleWakeup` tool, and the requested delay can be clamped, meaning adjusted to fit a limit. The required fields of `ScheduleWakeupOutput` tell her what was actually set:

```typescript
{
  scheduledFor: number;
  clampedDelaySeconds: number;
  wasClamped: boolean;
}
```

`scheduledFor` is the wakeup's scheduled time as an epoch millisecond timestamp, so `new Date(scheduledFor)` gives her page the time to display. `clampedDelaySeconds` is the delay that was used, and `wasClamped` says whether the requested delay was clamped. She can show a note beside the time whenever `wasClamped` is true.